**Messaging an agent whose tool call hasn't finished**

Sending a follow-up message to an agent in Claude Managed Agents and getting a response while a tool call is in flight requires one setting at session creation. The same setting lets the agent continue its work during that time. It launched in beta on December 9, 2026, with a warning: the client's way of answering tool calls becomes different once it is on. The setting is `async_tools`, and this is its value:

```json
{"type": "enabled"}
```